**Turning off Remote Control in Claude Code**

Remote Control in Claude Code can be switched off from a settings file, and the switch is not reserved for administrators. A developer can put it in user, project, or local settings, and an organization can put it in the managed settings it deploys. In every one of those four places the key name is the same: `disableRemoteControl`.